**What changed and what stayed the same on the Claude status page (December 11, 2026)**

Anthropic announced on December 11, 2026 that it was rolling out a new way to display how uptime is measured on the Claude status page. The comparison below sets the earlier method beside the new one.

| | Incident-based uptime | Request-based uptime |
|---|---|---|
| Calculated from | Posted incidents | The share of requests that succeed |
| Place on the status page | Still available | The new calculation, announced December 11, 2026 |

**What changed.** The basis of the uptime figure moved from posted incidents to request outcomes. Under the new method, the share of successful requests is taken for each five-minute window.

**What stayed.** Incident-based uptime was not removed. It remains on the Claude status page, so a reader who has followed the older measure can still consult it there. The daily ranges and the monthly numbers can be downloaded.

**What the change does not touch.** A service level agreement, or SLA, is a commitment to a customer about the level of service. Anthropic's statement on this point was brief: "Customer service level agreements (SLAs) don't change." The December 11, 2026 change concerns how the status page calculates and displays uptime, and a customer with an SLA has, according to Anthropic, the same agreement after the rollout as before it.

Because both measures are now available, anyone quoting an uptime number from the Claude status page can state which one it is, request-based or incident-based.